**Q: Some of our members have Chat and Cowork unified turned on. I assumed the Claude org Analytics API would blend their chatting and their Cowork sessions into one set of numbers. Does it?**

It keeps them apart. In the Claude platform's organization Analytics API, `AnalyticsChatCoworkUnifiedMetrics` describes one user's activity in Chat and Cowork unified on one day, and it has two parts: `chat` holds chat activity, and `sessions` holds Cowork session activity. Two related objects describe each kind. `AnalyticsChatCoworkUnifiedChatMetrics` covers chat activity, and `AnalyticsChatCoworkUnifiedSessionsMetrics` covers Cowork session activity. Both of those objects are limited to activity recorded while members had Chat and Cowork unified turned on.